**The `--plugin-dir` flag in Claude Code**

`--plugin-dir` loads a plugin from a directory and takes the plugin's root: the directory containing `.claude-plugin/plugin.json` and component directories such as `skills/`.

```shell
claude --plugin-dir ./my-marketplace/plugins/my-plugin
```

To confirm the result, type `/plugin` in the session and open **Installed**, where the plugin's details pane lists its components. Pass the plugin directory itself and not the marketplace root above it.